A fallback retry, which sends a refused Claude request to another model, is its own charge on Claude Platform. It is priced at the rates of the fallback model, the one that takes over the request. The retry's cost doesn't replace the refusal's cost: if the refusal was billed, the retry is added to it. The rule is the same on every platform.